**I've got my parameters set up in C#, but nothing has gone to Claude yet. Which method actually sends it? I was looking for something called Send.**

The method is `client.Messages.Create`, and you await it. In the official Anthropic SDK for C# (the `Anthropic` package, version 10 and above), you pass it a `MessageCreateParams` object, which describes the request, and receive the message back:

```csharp
AnthropicClient client = new();

MessageCreateParams parameters = new()
{
    MaxTokens = 1024,
    Messages = [new UserMessageParam("Hello, Claude")],
    Model = Model.ClaudeOpus5_6,
};

var message = await client.Messages.Create(parameters);

Console.WriteLine(message);
```

The last line prints the result to the console. Include `using System;`, `using Anthropic;` and `using Anthropic.Models.Messages;` at the top of the file.